A bookkeeper for a family restaurant wants to know where the expense and margin figures in the owner's daily snapshot come from, given that the books are kept in QuickBooks. The business-pulse skill in Anthropic's small-business plugin (GitHub repository anthropics/knowledge-work-plugins) includes a specific warning on this point: "Do not trust a QuickBooks summary object." Claude is told to take expenses, margin and accounts payable (AP) aging buckets from the report rows or from the detail call instead of from that summary. The skill points to the plugin's `shared/quickbooks-report-traps.md` file for this rule. For the restaurant, that means those three kinds of figures in the pulse should trace back to row-level or detail data.